**Improving a first draft from Claude Cowork**

If a recap deck from Claude Cowork should follow the structure and voice of something the team already likes, the user places that piece in the working folder and Cowork matches it, a practice known as adding an example to match. If the goal is several approaches to choose from, the user includes "draft three versions with different angles" in the request and keeps the strongest result, which is the practice of asking for options.